A parking app's developer treats every Helm change as cheap to undo. Today's change moves the connection between Claude and the garage tools onto a new signing authority that the team created.

This one is different. On a Claude Enterprise MCP tunnel with your own certificate authority (CA), running setup puts the new certificate in service, and `helm rollback` doesn't undo that. Once `certificates.caSecret` names the Secret holding the new CA, run setup in each cluster by upgrading at the chart version and digest from your records:

```bash
helm upgrade mcp-tunnel \
  oci://us-docker.pkg.dev/anthropic-public-registry/charts/tunnel:<chart-version>@<chart-digest> \
  -n mcp-tunnel \
  -f values.yaml \
  --set setup.force=true
```

Use your install's name if it isn't `mcp-tunnel`. An install managed by Argo CD skips this command. There, set `setup.skip: false`, run one full sync, and then set the value back to `true`.